**`suggest_connectors`**

`suggest_connectors` is a tool described in the cowork-plugin-customizer skill, part of the cowork-plugin-management plugin in Anthropic's anthropics/knowledge-work-plugins repository. It lets users install or connect MCPs. The input is an object whose `directoryUuids` field holds an array of UUIDs, and the output is rendered UI with a Connect button for each MCP.

```json
{ "directoryUuids": ["uuid1", "uuid2"] }
```